`MEETING_FAIL_INCORRECT_MEETING_NUMBER` and `MEETING_FAIL_INVALID_TOKEN` are the two join errors marked ABORT in the Meeting SDK Bot (Linux) guide of the partner-built Zoom plugin. The first means the meeting ID is wrong, which the guide classes as a configuration error. The second means the OBF ("on behalf of") token, which lets the bot join for a Zoom user, is invalid or expired, so a new token is needed. A bot should not retry either one.